**Credentials for Enterprise Frontier Safeguards onboarding calls**

*EFS onboarding calls: how do I authenticate? Laptop for now, an automated job later.*

There is one credential for each of those situations. On your own machine, use CLI sign-in. For the automated job, which counts as a workload, use a Workload Identity Federation token that has the `workspace:developer` scope.

Onboarding calls are the user profile and eligibility list calls that a platform makes to onboard a customer to Enterprise Frontier Safeguards (EFS) on Claude Platform. Whichever credential you pick, it can be for any workspace in the organization that carries your customers' traffic.